**Design note: sizing long documents and long outputs on Claude models**

*Problem.* A report generator reads large text collections and writes long results. It currently runs on Claude Haiku 4.5, which takes text and images in and returns text.

*Input size.* Haiku 4.5 has a context window of 200K tokens, or roughly 150k words. Claude Haiku 5.5 has 1M tokens. Five times the tokens should not be read as five times the words, because word capacity depends on the tokenizer. On the current tokenizer, which arrived with Claude Opus 4.7, 1M tokens holds roughly 555k words or 2.5M Unicode characters. Models before it fit about 750k words in 1M tokens.

*Output size, synchronous.* The Messages API caps Haiku 4.5 at 64K output tokens. Haiku 5.5 doubles that to 128K.

*Output size, batch.* For results above those caps, the Message Batches API has a beta option. With the `output-300k-2026-03-24` beta header, these models support up to 300k output tokens: Claude Opus 5.5, Claude Opus 5, Claude Sonnet 5.5, Claude Sonnet 5, Claude Haiku 5.5, Claude Opus 4.8, Claude Opus 4.7, Claude Opus 4.6 and Claude Sonnet 4.6. Haiku 4.5 does not appear in that list, so this design does not count on the header for it.

*Decision.* Reports that may exceed 128K output tokens go to Haiku 5.5 through the Message Batches API with the beta header. The service looks up Haiku 4.5 limits and capabilities through the Models API, which exposes them programmatically.